**The playground plugin's README in claude-plugins-official shows four templates, so the skill only has four to pick from, correct?**

Not quite. The README names four, but the playground skill's own instructions in `SKILL.md` list six templates in the `templates/` folder:

- `design-playground.md`
- `data-explorer.md`
- `concept-map.md`
- `document-critique.md`
- `diff-review.md`
- `code-map.md`

The first four are the ones that the README mentions, and `diff-review.md` and `code-map.md` are the two that it leaves out. Each template guides Claude in building one type of playground, meaning a self-contained HTML file with interactive controls, a live preview and a prompt the user copies back into Claude. The skill belongs to the playground plugin in Anthropic's claude-plugins-official repository.